We run Claude Sonnet 4.5 on Amazon Bedrock, not the Claude API. My understanding is the Claude API retirement date doesn't automatically apply to us. Correct?

Correct. Anthropic's changelog entry of Nov 30, 2026, announces the retirement of Claude Sonnet 4.5 on the Claude API, and it notes that Amazon Bedrock sets its own schedule, so the date there can differ. The same holds for Claude Models on Google Cloud (Google managed). "Can differ" is not a promise that the model stays available longer on either platform, so the date that governs a Bedrock or Google-managed deployment is the one in that platform's own schedule.